**Per-request failure counts exaggerate breakage**

Per-request failure counts give an inflated picture of preserved-thinking damage on the Claude API. Preserved thinking, present on models such as Claude Fable 5.1 and Sonnet 5.5, binds each `thinking` block to everything sent before it. A single edit to an earlier turn therefore invalidates all thinking blocks that come after that turn. The stale block is then replayed with each later request and fails again every time, so one underlying edit is tallied repeatedly.